**Claude hit `max_tokens` in the middle of thinking. Is the conversation dead, or can the user just reply?**

The user can reply. The Claude API accepts a thinking block that `max_tokens` cut off, provided a `user` message comes after it. That following message matters, because a request that ends with a thinking block gets a 400 error.

**Related: some of my thinking blocks are empty. Could I type notes into them for Claude to read?**

It won't have any effect. The Claude API ignores text that you add to an empty thinking block, so the notes never reach Claude that way. Leave the empty block as it came, signature included.